**My script retried a Claude Tag channel removal and the second attempt got a 404. Did the first one fail?**

A 404 on the retry is what you get after a successful removal. Once a request to the beta endpoint `DELETE /v1/organizations/claude_tag/slack_channels/{id}` returns, the channel's `slch_` identifier starts returning 404 immediately, so repeating the removal for that identifier returns 404 too.

The 404 doesn't wait for the cleanup to finish. Settings and Bundle Targets are deleted at once, while sessions, transcripts, memory, routines and published artifacts are deleted in the background after that. Write your retry logic to expect a 404 for an identifier that has already been removed.